Overnight, a translation service for online shops begins failing for one merchant. The calls worked yesterday, and now the Claude API answers each with 401 `authentication_error`. The service charges Claude usage to each merchant through linked billing, the beta Claude Platform OAuth feature that bills a customer's own Claude organization, and it authenticates with the merchant's access token.

On a request that carries a customer's access token, this error says that the token has stopped working. There are three possible reasons: it expired, a refresh replaced it, or it was revoked.

The developer has two ways to recover. If the service already holds a newer access token for that merchant, the request should go out again with the newest one. Otherwise, the service refreshes the merchant's OAuth tokens and resends the request with the new access token.